Whenever adding Claude to a Slack channel fails over a bad value, a cleanup job at a solar installer removes the channel from Claude's list and starts from scratch. The developer would like a shorter path.

The Claude Tag API (beta, Claude Enterprise organizations only) offers one. Two channel setup errors leave the channel set up with nothing stored. The first is `slack_channel_set_up_settings_refused`, a `400` whose message has this form:

```text
settings.{setting}: {reason}
```

The second is `slack_channel_set_up_environment_not_found`, a `404`:

```text
settings.environment_id: names no environment the organization can use
```

After either one, the job corrects the setting that the message names. It then either changes the channel's settings, with the new ID found in `error.details.slack_channel_id`, or sends the setup request again.